Raj created a "Building Inspectors" group in his agency's directory this morning. He wants its members sent to their own organization in Claude for Government, but the group is missing from the list of choices.

The feature he needs is a provisioning rule, found in the **Provisioning rules (SCIM)** section of the console. That section appears once SCIM, the protocol identity providers use to push users and groups, is connected. Its rules match on directory groups that the identity provider has synced, and they decide where a user is placed when the directory provisions or updates them. Raj chooses from the synced list, so a group that hasn't synced yet won't appear in the picker.

Once the group has synced, he can select it and add the rule. He should look at existing placements first, since adding, reordering, or removing provisioning rules can move already-placed users.